**Managed settings and Claude Code plugins**

Managed settings are how an administrator enforces plugin controls across an organization that uses Claude Code. Five controls are available through them: allowlisting or blocklisting marketplace sources (a marketplace is the catalog Claude Code fetches a plugin from), force-enabling plugins, turning off the `--plugin-dir` and `--plugin-url` flags together with the `CLAUDE_CODE_PLUGIN_DIRS` variable, limiting hooks to those from managed settings and force-enabled plugins, and using `syncClaudeAiPlugins` to keep plugins from members' claude.ai accounts from loading in terminal sessions.